**Postmortem: JSON decode errors in our Claude tool-call handler**

*Summary.* Our direct integration with the streaming Claude Messages API failed on tool calls. Two assumptions in the event handler were wrong.

*First mistake.* The handler read arguments from the `content_block_start` event of the `tool_use` block. That event supplies the tool's `name` and the call's `id`, but its `input` is just `{}`, so our weather function received no location.

*Second mistake.* The patch moved to `input_json_delta` events, which is the right place, but it parsed every `partial_json` string separately. A fragment is only a slice of the arguments. It can be an empty string, or it can end in the middle of a word. In a `claude-opus-5` call to a `get_weather` tool, the arguments came in six pieces:

```python
import json

fragments = ['', '{"location":', ' "San', ' Francisc', 'o,', ' CA"}']
arguments = json.loads("".join(fragments))
# {'location': 'San Francisco, CA'}
```

None of those pieces parses alone. Joined in order, they form `{"location": "San Francisco, CA"}`.

*Fix.* The handler now saves `id` and `name` when the block starts, appends each fragment, and parses once `content_block_stop` arrives. It runs the tool only when the stop reason is `tool_use`, since a `tool_use` block can also stay open with no `content_block_stop`.

*Related question.* Engineers asked about the gaps between events. By default, the API buffers each key and value in `input` until it is complete. Fine-grained streaming of parameter values is available through `eager_input_streaming`, which is switched on tool by tool.